**I read that tool search on the Claude API always tops out at five results. My logging code also finds no `query` field. What's going on?**

Five is the default, not a ceiling. Claude can include an optional `limit` in the `input` of its `server_tool_use` block (the search call), an integer from 1 to 10,000 that caps how many matching tools come back.

The missing field depends on the variant. BM25 search stores the search text as `query`, while regex search stores it as `pattern`, so a regex call looks like this:

```json
"input": { "pattern": "weather", "limit": 10 }
```

Have your logger read either key, and treat an absent `limit` as 5. Both variants run on Claude 4.5 and later models.